ga4-results-recap, a skill in the Google Analytics Skills by PaidSync.ai plugin for Claude, writes a plain recap of Google Analytics 4 (GA4) results. The recap can cover a week, a month or a quarter. It reports sessions, users, engaged sessions, key events and revenue, compares them with the period before and with last year, and breaks them down by channel, campaign and landing page.